**Limiting model choice in Claude Code, including Default**

An admin who wants Claude Code CLI users to choose from an approved set of models works in managed settings. For a deployment on a cloud provider, the delivery routes are a Claude apps gateway, a file, or an OS policy. Two settings do the job. The list of selectable models goes in `availableModels`, and the Default option is brought under it by adding `enforceAvailableModels`. Because this shapes only in-app choices, it doesn't replace the provider's own access policies.